**Letting gateways and proxies share an MCP prompt list**

A caching proxy or shared gateway in front of a Model Context Protocol (MCP) server MAY store a `prompts/list` response and serve it across different authorization contexts when the server has declared that the response holds no user-specific data. The same permission extends to any client. In specification 2026-07-28, a server makes this declaration by setting the result's `cacheScope` field to `"public"`.

```json
{
  "resultType": "complete",
  "prompts": [{ "name": "code_review" }],
  "ttlMs": 600000,
  "cacheScope": "public"
}
```